**Which audience your authorization server should expect**

An authorization server checking Claude's identity token under Claude Tag's federated agent access needs to know which value names it as the recipient. The answer depends on setup: with an issuer identifier supplied, expect that identifier character for character; without one, expect the registered token endpoint URL unchanged. The **Audience** row in the **Connect an authorization server** dialog displays whichever applies. The value arrives as a one-element array in the token's `aud` claim.